**Some tools in my connector's policy list have a "Widget tool" badge. What does it mean, and will members be prompted every time if I switch one on, like with the other tools?**

The badge marks a tool made for the connector's widgets, which are the interactive pages the connector shows in Claude Desktop.

Switching it on works differently from an ordinary tool. In a Claude for Government connector's **Tool policy**, an ordinary switched-on tool needs approval each time Claude uses it. When you switch on a tool with the **Widget tool** badge, Claude Desktop treats it like a tool you did not list. The member's own choices then decide whether Claude asks first, and they can include lasting approval.